**Q: My dashboard shows request counts from the Claude Enterprise user cost report, and they went blank after I added a token-type breakdown. What happened?**

The `requests` field, which holds the number of API requests in a row's scope, is null whenever `group_by` includes `cost_type` or `token_type`, because the count has no per-component attribution. Read the count from the ungrouped response of `GET /v1/organizations/analytics/user_cost_report` instead.

One more detail matters for the dashboard's labels: for sandbox or code-execution events, `requests` counts execution spans rather than HTTP requests, and those rows surface with `product: null`. This is a legacy endpoint for organizations on a Claude Enterprise plan, called with an API key that has the `read:analytics` scope.